**Worked Example: Following One Call Through a Zoom Phone CRM Integration**

Suppose a team wants its staff to phone customers from inside a customer relationship management (CRM) system. The partner-built Zoom plugin in Anthropic's knowledge-work-plugins GitHub repository covers this case in its guide "Zoom Phone Smart Embed CRM Integration," which joins Zoom Phone Smart Embed, OAuth-authenticated Phone APIs, and webhook/event ingestion. This example walks one call through the guide's five-step core architecture.

First, the integration authenticates its users and admins with OAuth. Second, it embeds Zoom Phone in the CRM side panel. A representative named Dana now opens the contact table and clicks a customer to place a call. The guide calls this "Click-to-call from account/contact table" and lists it among its high-value use cases.

The third step has the integration capture Smart Embed events and correlate them to CRM records, which here means the record of the customer Dana called. In the fourth step it turns to the Phone APIs and fetches call history and call element details. The fifth step stores the call outcome, Dana's notes, and any follow-up tasks.

Dana's call can touch the guide's other three high-value use cases as well. Recording how the call ended and syncing her notes is the case named "Post-call disposition and notes sync." A text message sent to the customer afterward falls under "SMS follow-up with status tracking." Her supervisor, meanwhile, could follow activity on a real-time dashboard that is fed by webhook updates, which is the fourth use case on the list.